Before letting an assistant touch years of accumulated to-dos, a freelance translator asks a blunt question: can it wipe anything out? She has long notes on several client jobs and does not want them to vanish after a misunderstood request.

For the Taskaid connector in the Claude marketplace, the answer has two parts. Taskaid is a personal workspace for task management and day planning, and none of the tools it gives Claude deletes anything. However, a save can replace a note or a day's plan. That means a long client note can be overwritten when Claude saves a new version of it, and the same applies to the plan for a day. If she wants a note's existing text kept, it is worth saying so when she asks Claude to edit it.